Commercial counsel at a retailer has read the review of a cleaning contractor's agreement and agrees with the proposed fixes. She now wants them as visible edits in a document, with a reason attached to each one.

The vendor-agreement-review skill in the commercial-legal plugin, from Anthropic's claude-for-legal repository, covers this with its redline document. A redline is a marked-up version of a contract that shows proposed changes. This format isn't the default, so she has to ask for it. When she does, the skill tells Claude to output a .docx with tracked changes and to use the docx skill to make it.

Each change carries a comment citing the playbook position, which is the team's own stance on that term as recorded in `~/.claude/plugins/config/claude-for-legal/commercial-legal/CLAUDE.md`. She can therefore trace every edit back to a position her team holds.